When a multi-turn Claude API agent feels slow, count its model calls early on. Time to first token is paid once per call, so a loop with many calls accumulates that wait many times, and the number of calls is often what dominates. Reducing that number and letting calls overlap is the approach known as agent-loop efficiency.